A repository's shared `.claude/settings.json` can't approve its `.mcp.json` MCP servers in Claude Code until you accept the folder's trust dialog. Up to that point, approvals in that file are ignored, both during the session and when you run `claude mcp list` or `claude mcp get`, while approvals from user settings, managed settings and the `--settings` flag are honored. The keys subject to this restriction are `enabledMcpjsonServers` and `enableAllProjectMcpServers`, which are otherwise allowed in any settings file.